**When Claude tab sessions fall back from gRPC to `http/protobuf`**

An HTTP proxy or a Windows device changes how Claude tab sessions in Claude Desktop on third-party (3P) send telemetry to an OpenTelemetry collector. On Windows they export over `http/protobuf` even though gRPC was requested. On other platforms the same substitution happens once the Claude Code engine has an HTTP proxy, which can come from three places: operating system proxy settings, a pinned proxy, or `HTTPS_PROXY`/`HTTP_PROXY` in a Claude Code settings file. The collector address stays the same. This fallback applies only when the transport key, `otlpProtocol`, is `grpc`.